After inheriting a car-rental pricing agent, a contractor finds a dozen vaulted keys and no notes. Some were made in the Console, some by script, and several were edited later. She begins reconstructing each key's history to work out whether it gets filled into headers, bodies or both.

Claude Managed Agents already reports the answer. For an `environment_variable` credential, `injection_location` controls where the real secret replaces the sandbox's placeholder, and the API response always returns both fields with their resolved values:

```json
"injection_location": { "header": true, "body": false }
```

This holds even when the original request omitted the object or supplied just one field. Reading it is more reliable than guessing, because the rules vary. API creation without the field enables both locations, the Console defaults to header-only, and updates merge field by field. Reads return metadata only, as secrets are write-only.